**Recording the session entrypoint in OpenTelemetry metrics**

Teams collecting OpenTelemetry metrics from Claude Code could have the session entrypoint attached to those metrics beginning May 27, 2026, with version 2.1.152. Including it required opting in by setting `OTEL_METRICS_INCLUDE_ENTRYPOINT=true`. With that in place, the entrypoint was reported as the metric attribute named `app.entrypoint`.